A podcast company summarizes episode transcripts with Claude Models on Google Cloud (Anthropic managed). The developer would like the summaries generated on US machines and needs to know which models she can choose from.

Data residency handles this: adding `inference_geo` with the value `"us"` to a Messages API request runs inference only on US-based infrastructure. On Claude Models on Google Cloud (Anthropic managed), it is available through the Messages API for these models:

- Claude Fable 5.2, 5.1 and 5
- Claude Mythos 5.2, 5.1 and 5
- Claude Opus 5.6, 5.5, 5, 4.8, 4.7 and 4.6
- Claude Sonnet 5.6, 5.5, 5 and 4.6
- Claude Haiku 5.5

Claude Haiku 5.5 or Claude Sonnet 5.5 would both qualify for the transcripts. She sets the parameter on each request, because the workspace's inference geo settings are not configurable on this platform. US-only inference costs 1.1x the standard rate.